# Lecture notes: when Claude Haiku 5.5 thinks before using a tool

**1. The default state.** A Messages API request to Claude Haiku 5.5 that says nothing about `thinking` gets adaptive thinking. It remains on until a request sends `thinking: {"type": "disabled"}`. Consequently the first content block may be a thinking block, and client code should choose blocks by their `type` field.

**2. The role of `tool_choice`.**

| Setting | What the response does |
| --- | --- |
| `any` | Starts with the tool call, no thinking |
| A named tool | Starts with the tool call, no thinking |
| `{"type": "auto"}` | The model can think first |

With `auto`, the prompt should explain when the tool is to be used.

**3. Why this comes up in classification.** Claude Haiku 5.5 rejects assistant prefill (a final assistant turn for the model to continue), which some code used to pin down output. Tools with enum fields take over for classification, structured outputs cover output format generally, and a system prompt request for a direct answer removes preambles. Someone sorting news articles by topic with an enum tool therefore faces the table above: forcing the tool gives an immediate call, while `auto` leaves room to reason.

**4. Handling the blocks.** Return `thinking` blocks unmodified alongside tool results. By default they look hollow, with a `signature` and an empty `thinking` field, but they still go back as received.

**5. Accumulation.** Earlier turns' thinking blocks stay in context on Claude Haiku 5.5 and raise input tokens, whereas Claude Haiku 4.5 retains only the latest turn's. Thinking block clearing removes the older ones.